`BetaToolRunner` is the beta tool runner in Anthropic's Go SDK for the Claude API, and it runs the tool use loop automatically. One of its features is schema generation: a tool's input schema is built from the `jsonschema` tags on a Go struct. The struct below declares a required `city` field with a description. `toolrunner.NewBetaToolFromJSONSchema` takes a tool name, a description and a handler that receives this struct, and produces the schema from it.

```go
type GetWeatherInput struct {
    City string `json:"city" jsonschema:"required,description=The city name"`
}
```